Posting review findings as a pull request comment in Claude Code no longer requires a second cloud session. As of version 2.1.269, the comment goes up directly when the findings come in, and the comment link is printed afterward for the user. This applies to the `/ultrareview` command when it is run with the `--post` flag, as `/ultrareview --post`.